# Decision guide: picking an MCP restriction pattern for Claude Code

Administrators of Claude Code can set how freely users connect MCP servers. Find the goal below that matches yours.

**You want MCP off.** Deploy the `managed-mcp.json` file with an empty server map. A few servers still load under this file's exclusive control, for example those provided through `managedMcpServers` and the in-process servers registered by the app that started the session.

**Everyone should run the servers you pick, not their own.** This is fixed deployment. List the servers in `managed-mcp.json`; each user receives them, and servers that users configure in Claude Code don't load.

**Everyone should get certain remote servers and keep their own.** Choose provided servers, which means listing the remote servers under `managedMcpServers` in managed settings.

**Users may choose, but only from your list.** The approved catalog pattern combines `allowedMcpServers` with `allowManagedMcpServersOnly: true`. Users add the approved servers they want, and everything else is blocked.

**An allowlist is enough even if users extend it.** Set `allowedMcpServers` and leave out `allowManagedMcpServersOnly`. The result is a soft allowlist, which users can broaden in their own settings.

**Servers should arrive through plugins.** Put `mcp` in the `strictPluginOnlyCustomization` list. Users can then no longer add servers through `~/.claude.json` or `.mcp.json`. Skills-directory plugins stop loading as plugins, while servers from other plugins continue to load.

**Only known-bad servers need blocking.** Use `deniedMcpServers` alone, the denylist only pattern.

**Nothing needs restricting.** Deploy no managed MCP configuration, and if your organization uses the Enterprise Admin Console, leave the **Allow local MCP servers** switch on.